**If a variant scores higher, why should I care whether I can explain it? A gain is a gain.**

An unexplained gain has two weaknesses: you can't attribute it to a cause, and it may not generalize. When you hill-climb a Claude-powered app, meaning you repeatedly change it and re-run a fixed eval, prefer an eval with an inspectable mechanism, one where you can see why a variant won. Good evidence includes an artifact that the agent wrote and then reused, or a tool-call trace showing what it did. An eval that hands back only a black-box delta between two scores gives you neither. Given a choice between evals or slices, favor the one that exposes this evidence.